**Usage and replies for delivered cross-session messages**

A cross-session message in Claude Code, once delivered, counts toward usage like a prompt you type. The receiving Claude can answer the sender with the `SendMessage` tool. Replies have exceptions: certain cases involving other machines and cloud sessions, and setups where messages are refused or the `SendMessage` tool has been removed. Messaging requires Claude Code v2.1.224 or later on macOS and Linux, or v2.1.234 or later on native Windows.